Estimating how much context an enabled Claude Code plugin takes means treating its components separately. The long body of a skill or agent costs nothing until it is actually used, although names and descriptions of items Claude can invoke by itself appear every turn. For the plugin's MCP servers, the per-turn addition is governed by a separate mechanism, MCP tool search.